**Our engineering org already uses Claude Code on Claude for Teams and has grown a lot. What would we actually gain by moving to Claude for Enterprise?**

Three capabilities come on top of what you have now: domain capture, role-based permissions, and access to the compliance API. Claude for Enterprise builds on the Claude for Teams feature set, which already covers collaboration features, admin tools, SSO, billing management and server-managed settings for organization-wide Claude Code configuration.

The two plans target different organizations. Claude for Enterprise is best for larger ones with security and compliance requirements, while Claude for Teams is best for smaller teams that want a quick start. The upgrade question comes down to whether you need any of those three additions.